Kenji, a researcher at a materials lab, remembers picking a particular Claude model as an advisor in Claude Code, then finding it missing from the list of choices. His organization has access to that model, and he wants to know whether the option came back.

It did. Claude Code 2.1.232 offered Fable 5 as an advisor in `/advisor` again. The change came with a condition: it applied to organizations with Fable access, so a team without that access was not covered by it.

There is also a consent step. Usage-credits consent is set up through a different command from the advisor picker:

```
/model fable
```

Kenji's path in that release is to set up usage-credits consent through `/model fable` and to choose Fable 5 in `/advisor`.